**Worked example: scoring a 7th grade ELA lesson plan**

Suppose a developer has a 7th grade ELA lesson plan written by a language model and wants to score it with the rubrics in the `evals` directory of anthropics/k12-teacher-skills.

**Choosing files.** The folder `k12-lesson-plan-creation/rubrics/` contains `shared.csv`, the core criteria for every lesson, and four subject files: `math.csv`, `ela.csv`, `science.csv` and `social_studies.csv`. The developer applies `shared.csv` first and then layers on `ela.csv`, which extends it.

**Setting aside conditional criteria.** A criterion with a value in its `Conditional` column, such as `K-5` or `ELA-Gr8+`, applies only when that condition is met. A criterion marked `K-5` does not match this lesson, so it is skipped and is not recorded as a failure. The same logic covers a criterion on CGI-style number talk structures, which is for K-5 math only, and a criterion on source range, which applies to social studies but not ELA.

**Deciding what to look at.** Each criterion sits in one of four buckets: `P` for Pedagogy, `R` for Rigor, `O` for Output/Formatting and `M` for Model Scaffolding. The sample judge prompt in the evals README gives an LLM judge the lesson-plan documents as attached files, the model's final chat response and the rubric. `M` criteria are graded on the chat response and the rest on the documents. If the chat reply claims content that the documents lack, the claim does not satisfy a `P`, `R` or `O` criterion.

**Reading the result.** Criteria score independently. Should the lesson fail `R2`, that failure points to cognitive demand in particular and does not just label the output "bad." Across a whole prompt suite, the README suggests considering per-criterion pass rates, depending on the situation, because aggregate pass rates can mask meaningful gaps.